The goal of a hillclimb, the loop that improves a Claude-powered app against a fixed eval, sets three things. First is the primary target at which the analyzer is pointed each round. Second is the metric that the stopping condition is phrased against. Third is the set of guardrails: every other recorded metric becomes a constraint that must not regress outside noise, and it is no longer something to improve.